**When an endpoint's response counts as a failed hook in Claude Code**

An endpoint serving a Claude Code HTTP hook should answer with a 2xx status and either no body or a JSON object. A successful status with some other body, such as plain text, is invalid output and counts as a failure. So does a status outside the 2xx range, and so does a connection that fails. Whether such a failure stops the action depends on the hook's `onFailure` field: setting it to `"block"`, supported from v2.1.295, makes it do so on events like `PreToolUse`.